canva-creator, a campaign skill in Anthropic's small-business plugin, routes content down one of two paths according to channel. The `Canva (social)` path covers Instagram, Facebook, X/Twitter and LinkedIn, and it produces a Canva design, a caption and a scheduled HubSpot post. The `Text-only` path covers email, meaning newsletter, marketing and drip messages. For those, the skill produces a subject, preheader and body, surfaced inline so the owner can send them from their own tool.